"Check why my deployment is failing" is a plain-language request that a Claude Code user can make about an app on Railway. Other requests of the same kind are "Show CPU and memory metrics for my service", "Create an S3 bucket in the Amsterdam region", "Create a new Postgres database for my project" and "Deploy my app to Railway". All of these are example prompts given for the Railway plugin, which works by asking Claude in natural language to manage Railway infrastructure.